**Q: What does this Claude Code error want from me?**

```text
Error: --agents takes a JSON object, or a file path only with --print (-p)
```

Claude Code read your `--agents` value as a file path while you were starting an interactive session. Loading subagent definitions from a file works only in non-interactive mode, which `--print` or `-p` turns on.

Which fix applies depends on the kind of session you want. To stay interactive, pass the definitions as inline JSON. To keep them in a file, add `-p` so Claude Code reads them from there. If you meant to pass inline JSON all along, check your quoting, because a value that doesn't begin with `{` and isn't valid JSON is read as a path.